**I'm writing a plugin with a `tool.list` hook that drops a tool. I assume the agents keep their own tool lists and only the model is affected?**

That assumption is mistaken for Claude Code 2.1.323. The release changed `tool.list` plugin hooks so that the tools they add or remove apply to the model and to every agent. If your hook removes a tool, the removal reaches the agents as well as the model. The same goes in the other direction: a tool that the hook adds applies to the model and to each agent alike.